Public links, which let anyone holding the link view a snapshot of a Claude chat, are available on four plans: Free, Pro, Max, and Ultra. Members of Team and Enterprise plans can't create them. On those two plans, chat sharing stays inside the organization, and a shared chat is visible only to members of that same organization who are signed in.